**Q: On Windows with the native install, I think Claude Code's mode-switching key went from alt+m to shift+tab. Did I imagine that? What else was in that update?**

You didn't imagine it. Claude Code 2.0.31 changed the Windows native installation to use shift+tab as the shortcut for mode switching instead of alt+m.

Anthropic's changelog has two more entries for 2.0.31. Vertex gained support for Web Search, limited to supported models. For VS Code, the release listed the `respectGitIgnore` configuration, which is for including .gitignored files in file searches and defaults to true. The 2.0.30 notes had already listed that same configuration.